A web agency builds on Cloudflare and wants each agent session in a container there. The tech lead asks whether sessions for unrelated projects would be shielded from one another.

The matching example is `cloudflare-containers/`, a webhook-started demo for Claude Managed Agents in `managed-agents/self-hosted-sandboxes` of Anthropic's `claude-quickstarts` repository. A Cloudflare Worker starts one Cloudflare Container per session, and the container runs the `ant` CLI:

```
ant beta:worker run
```

It carries a warning. The environment key, the credential for the self-hosted environment's work queue, goes into the container. The baseline `docker/` demo does the same, and there an agent can read its container's environment, so containers do not protect sessions from each other. The `cloudflare-containers/` demo should be used only when sessions trust each other, so the lead has to settle that question before adopting it.